**Q: After I validate a marketplace repo, can I fetch the result again later by ID?**

No. The Validate Plugin Marketplace Repository endpoint (`POST /v1/organizations/plugin_marketplaces/validate_repository`) returns a `BetaPluginMarketplaceValidationReport`, whose `type` is `plugin_marketplace_validation_report`. It is a report and not a stored object, so none of it can be retrieved afterwards. Save the response yourself if you want to keep it.

The report's fields include `valid`, `commit_sha`, `ref`, `total_plugin_count`, `manifest_error`, `manifest_error_code`, `plugin_errors` and `plugin_warnings`. The endpoint is part of the Plugins API, which is open to Claude Enterprise organizations only and closed to those with HIPAA readiness enabled.